Noor's customer-service router adjusts settings from one turn to the next. The cache report for a conversation blamed a change of model, yet her logs show the same model name on both requests, so she assumed the report was mistaken.

It can be accurate anyway. In Claude Messages API cache diagnostics, which a request gets by supplying `diagnostics`, the `cache_miss_reason` with `type: "model_changed"` (the `CacheMissModelChanged` object) is returned when a request's `model` or its `speed` differs from the previous request's. Noor should compare both values across the two requests. The object also includes `cache_missed_input_tokens`, the approximate number of input tokens that would have been read from cache had the prefix matched.

In Python, on the parsed response `message`:

```python
diag = message["diagnostics"]
reason = diag["cache_miss_reason"] if diag else None
if reason and reason["type"] == "model_changed":
    print("check model and speed;", reason["cache_missed_input_tokens"], "tokens missed")
```